# Why the signed-in account matters for shared Claude artifacts

Several artifact features in Claude depend on which account the recipient is using.

**Chats belong to the invited person.** Someone invited by email (beta) to a Claude Docs doc or a Claude Sheets sheet can click "Start chat" at the top to have Claude work on it with them. The label becomes "Chat" once one exists. Claude can do some of what that person's access allows, and the content it reads becomes part of a chat in that person's account. For sheets, the button is absent from Claude Mobile, so a browser is required.

**Reports depend on the address.** A recipient signed in with the address that an unexpected invitation was sent to can click "Report this invitation" in the email, or "Didn't expect this? Report this invitation" on the invitation page. This declines the invitation and blocks later ones from the sender, who receives no notice. A recipient signed in with a different address reports from the invitation page. The sender's invitations to that account are then blocked, yet the invitation isn't declined and can still be accepted.

**Usage is counted against the viewer.** A published chat artifact is a legacy artifact, made in a chat, that has a public link. People signed in on Free, Pro, Max, or Ultra plans can copy and save it, and features that use Claude draw on their own usage limits.

**Organization links need the organization account.** On Team and Enterprise plans, a chat artifact shared through "Share & copy link" opens only for users in the organization who are signed in with their Team or Enterprise account. Outsiders are excluded even with the External sharing setting on, and an artifact made in a project also requires access to that project.